A student building his first Claude Code plugin needs to connect it to a tool, and he cannot decide whether to run something locally, call a hosted service or hold a live connection open.

The conclusion of the server types reference in the plugin-dev toolkit's mcp-integration skill says to choose the MCP (Model Context Protocol) server type by use case. It pairs stdio (standard input/output) with local, custom or NPM-packaged servers, and SSE (Server-Sent Events) with hosted services that use OAuth. HTTP suits REST APIs with token auth, while WebSocket is for real-time bidirectional communication.

His tool turns out to be an NPM package, so stdio fits:

```json
{
  "filesystem": {
    "command": "npx",
    "args": ["-y", "@modelcontextprotocol/server-filesystem", "/path"]
  }
}
```

The other three types use a `url` with `"type"` set to `"sse"`, `"http"` or `"ws"`. The reference also advises testing thoroughly and handling errors gracefully.